Changelog updates are well suited to a Claude Code cloud session, which runs on cloud infrastructure with your GitHub repository. Claude reviews the commit history independently, extracts the meaningful changes, and follows your existing changelog format, so you can delegate the whole update and review it when complete. An example prompt:

```
Update CHANGELOG.md with all changes since the v2.3.0 release:
  - Review commits on main branch since that tag.
  - Categorize changes into "Added", "Changed", "Fixed", and "Removed" sections.
  - Include the commit hash for each entry.
```